**Q: On Max. Where do I install Claude Science?**

Use a computer and go to claude.ai/science. That is where people on the Pro, Max, and Ultra plans add the Claude Science plugins, which give Claude tools for analyzing data, searching the literature, and exploring results in a chat. Keep the address, because you return to the same page, again on a computer, whenever you want to add more plugins or manage the ones you have. Team and Enterprise plans have an extra first step, in which an Owner turns Claude Science on for the organization.